A coffee roaster's wholesale assistant lets Claude write scripts against an orders database. The developer holds the rows as native objects on the server and needs to decide what form to send them back in.

In programmatic tool calling on the Claude API, which needs the code execution tool at `code_execution_20260120` or later, each tool appears to Claude's Python code as a function. That function accepts a single dict of arguments and returns a string: the text of the `tool_result` that the developer sends. Structured data is therefore something the code parses for itself:

```python
rows = json.loads(await query_database({"sql": "<sql>"}))
```

Here `{"sql": "<sql>"}` is the one dict going in, and `json.loads` turns the returned text into rows. For a line like this to work, the roaster's server puts valid JSON text in the `tool_result`. A supported model such as `claude-opus-5-6` is required.